**Refused renewal and the end date**

A refused renewal is an attempt to renew an attestation that the Security posture page in claude.ai declines because of a hidden comment or one that could not be loaded. If the attestation has an end date, the refused renewal does not move it, so the attestation ends when that date arrives. Anthropic keeps storing the attestation and its comment afterward. The arrival of the end date does not end the refusal.